**Four Apollo calls in `sequence-load`, compared**

The `sequence-load` skill in the partner-built Apollo plugin for Claude Code and Cowork moves a person from search result to enrolled contact through four Apollo MCP Server tools. Each takes different inputs and has its own fixed setting.

| Purpose | Tool | Inputs | Notable setting |
|---|---|---|---|
| Search | `mcp__claude_ai_Apollo_MCP__apollo_mixed_people_api_search` | targeting criteria | `per_page` equals the requested volume, 10 by default |
| Enrich | `mcp__claude_ai_Apollo_MCP__apollo_people_bulk_match` | `first_name`, `last_name`, `domain` per person | `reveal_personal_emails` is `true` |
| Create | `mcp__claude_ai_Apollo_MCP__apollo_contacts_create` | `first_name`, `last_name`, `email`, `title`, `organization_name`, plus `direct_phone` or `mobile_phone` if available | `run_dedupe` is `true` |
| Enroll | `mcp__claude_ai_Apollo_MCP__apollo_emailer_campaigns_add_contact_ids` | `id`, `emailer_campaign_id`, `contact_ids`, `send_email_from_email_account_id` | `sequence_active_in_other_campaigns` is `false` |

The calls also differ in how many people they handle. The search returns a set of candidates, which the skill shows in a preview table of name, title, company and location. Enrichment works only on approved leads, in batches of up to 10 per call. Contact creation is done for each enriched person, and the skill collects every created contact ID. Enrollment then takes those IDs together as the `contact_ids` array.

In the enrollment call the sequence ID appears twice, because `id` and `emailer_campaign_id` are both set to it. The value for `send_email_from_email_account_id` is the ID of the chosen email account. The skill describes `false` for `sequence_active_in_other_campaigns` as the safe default.